Same-day delivery is the schedule Anthropic states for one route to Claude on Google Cloud: when a new feature or a beta goes live on the native Claude Platform, it ships to these Google Cloud customers that day. They also receive the full set of Claude API features. The route in question, announced as generally available on October 22, 2026, is Claude Models on Google Cloud (Anthropic managed).